**Running a test turn in Auto mode through your gateway**

Kenji, a DevOps lead at a game studio, wants proof that the model provider behind his gateway actually judges Claude's risky actions. Asking Claude casual questions has told him nothing.

Claude Desktop has a test for this, run on a device where **Server-side Auto mode checks** is on. Kenji writes down the current time in UTC, then opens a new Code session on the device itself, not on an SSH host. He picks a model that supports Auto mode and sets the permission mode to **Auto**. Next he requests something Auto mode reviews, such as creating a file outside the project folder or fetching a web page. If a card offering **Continue** appears, he selects it, since the session may record its result only after he answers. Even when the action or the turn fails, he goes straight on to export the diagnostic report.